**Claude Enterprise here. Skills are on, and our org's toggle for user-created skills is on, yet I still see no way to upload a skill. What else could block it?**

Check your custom roles. On the Enterprise plan, a member who has custom roles can upload a skill only when at least one of those roles includes **Create skills**. A single role with it is enough. If none of yours includes it, the upload choice is missing in claude.ai and the Claude desktop app, even with the **User-created skills** or **Members can create plugins** toggle on for the organization. Ask an Owner to change the setting.